An IT administrator notices something unusual while reading how Claude Tag handles permissions: a channel member with no direct access to a repository can ask Claude to read it, provided the channel's profile grants Claude that permission. He wonders whether the requester's own rights will ever count as well.

Anthropic said in its article on agent identity that it planned an identity-aware overlay for organizations with more complex clearance structures. The overlay would add user-level checks on top of the agent's scope. Claude would act only when two conditions hold: the channel's profile, which is the access admins give Claude in that channel, allows it, and the requesting user's own permissions allow it too.

This was stated as a future plan. Among the controls the article described as already available, admins can scope each channel's profile to its least-privileged member, and Enterprise plans offer role-based control over who can invoke Claude.